In a meal-kit planning tool, the main agent may read only grocer sites. The developer adds a nutrition specialist, gives it a food-database site, and finds that none of its lookups succeed.

This is how a multiagent session on Claude Managed Agents layers web filters. The coordinator is the lead agent, and roster agents are the ones it delegates to. A roster agent is bound at once by its own lists, those of every agent that called it, and the coordinator's current lists. `allowed_domains` lists intersect and `blocked_domains` lists union, so a roster agent can narrow access but never widen it.

Here `grocer.example.com` and `nutrition.example.org` share nothing. The tool stays available, but every call fails `url_not_allowed`, and the tool description tells the model so. The fix is to add `nutrition.example.org` to the coordinator's `allowed_domains`, which places the specialist's allow-list inside the coordinator's.